# A conversation about retrying transcript requests

Two engineers at a Claude Enterprise organization are pairing on a fetcher for the Compliance API's local session messages endpoint, `GET /v1/compliance/apps/sessions/local/{session_id}/messages`. It returns transcripts of sessions that ran on users' machines.

**Priya:** My plan was to retry every 429 and slow the whole job down, since we must be over quota.

**Tom:** Look at `error.details.error_code` first. When it says `transcript_read_server_busy`, which can happen on very large sessions, our organization hasn't exceeded a rate limit. Sleep for the seconds given in `retry-after` and resend the identical request, keeping its `page` value if there was one.

**Priya:** Very large sessions also gave me a 400 saying the page is too large to read. Same treatment?

**Tom:** The opposite. Don't resend that one. You were using `order=desc`, so start that session over from its first page, oldest first, without `order` or `page`, and allow the client at least 5 minutes before it times out.

**Priya:** Is every 400 about size?

**Tom:** No. A malformed session ID is also a 400, so read the message.

**Priya:** And a 404 means the session never existed?

**Tom:** It might. It can also mean every call aged past retention, the session belongs to an organization our key can't read, or zero data retention is in effect for it. If just the earliest calls aged out, we still get a transcript, opening with one `content_unavailable` placeholder whose reason is `retention_elapsed`.

**Priya:** Suppose our customer-managed encryption key gets revoked. Do we see empty messages?

**Tom:** We get 503 Service Unavailable. A `cmek_key_revoked` reason is reserved but isn't currently returned. We'll handle it anyway for forward compatibility.